**No more than 100 values per cost filter**

One hundred entries is the ceiling for a single list-style filter in a Claude API cost request. It covers the identity and key filters (`actor_ids[]`, `actor_types[]`, `api_key_ids[]`), the Claude Managed Agents filters (`agent_ids[]`, `deployment_ids[]`, `environment_ids[]`), the Claude in Slack filters (`claude_tag_categories[]`, `claude_tag_user_ids[]`), and also `claude_project_ids[]` and `context_windows[]`. All of these are query parameters of the beta Get Cost By Dimension endpoint, `GET /v1/organizations/analytics/cost`.